An organization on prepaid billing that looks in the Claude Console for a way to start sharing its Claude Code sessions with Anthropic won't currently find one. The only action the Console offers is leaving, for organizations that are already enrolled, and leaving can't be reversed there by rejoining. Earlier shared data also stays stored for up to two years. This is how the Console handles the Development Partner Program for prepaid accounts.